# What a Free plan user gets compared with other Claude plans

Someone on Claude's Free plan has access to Claude Design, Claude Slides, and Claude Docs, but a related feature is limited to five other plans. That feature is design systems. Pro, Max, Ultra, Team, and Enterprise are the plans that include design systems, and on all five the feature is in beta.